**Q: What topics does the employment-legal worker-classification intake cover?**

Six areas. The worker-classification skill in Anthropic's employment-legal plugin, which classifies a proposed engagement as employee, independent contractor, temp or vendor, groups its intake questions under these headings:

1. The work the person will do.
2. Control over how, when and where it is done.
3. Economics, such as pay and financial risk.
4. The arrangement the company wants to use.
5. The purpose or purposes the classification must serve.
6. Jurisdiction.

The jurisdiction question is specific: it asks where the person will physically perform the work.